**The `memory` field in a Claude Code subagent**

`memory` is a frontmatter field that gives a Claude Code subagent a persistent directory lasting across conversations. The subagent uses it to accumulate knowledge such as your preferences, your corrections and project decisions.

```yaml
---
name: code-reviewer
description: Reviews code for quality and best practices
memory: user
---
```

Subagent memory belongs to auto memory. Turning auto memory off with the `autoMemoryEnabled` setting or `CLAUDE_CODE_DISABLE_AUTO_MEMORY` makes the field do nothing, and the subagent launches with neither the memory instructions nor the memory tool access.